**Setup of the Claude Cookbook orchestrator-pattern notebook**

The Claude Cookbook orchestrator-pattern notebook (July 2, 2026) runs on Claude Managed Agents through the Anthropic Python SDK. It installs `anthropic>=2.0.0` and uses the beta `managed-agents-2026-04-01`, stored in a `BETAS` list and passed as `betas=BETAS` to `client.beta.agents.create`. The orchestrator, which plans and synthesizes, defaults to `claude-fable-5-1`. The workers, which read the web, default to `claude-sonnet-5-5`.

```python
%pip install -qU "anthropic>=2.0.0" python-dotenv

import os
import anthropic

BETAS = ["managed-agents-2026-04-01"]
ORCHESTRATOR_MODEL = os.environ.get("COOKBOOK_ORCHESTRATOR_MODEL") or os.environ.get(
    "COOKBOOK_COORDINATOR_MODEL", "claude-fable-5-1"
)
WORKER_MODEL = os.environ.get("COOKBOOK_WORKER_MODEL", "claude-sonnet-5-5")
client = anthropic.Anthropic()
```